# Troubleshooting: empty messages in a Claude tool conversation on Amazon Bedrock

**Symptom.** A Python application gives Claude a tool on Amazon Bedrock, and its conversation history fills with messages that have no content. They appear after simple questions such as "What is 1+1?".

**Cause.** The code processes tool results after every response and appends them to the history without checking whether a tool was requested. Offering Claude a tool does not mean that each response asks for it. In a multi-turn conversation, any given response may be a tool request or a direct answer, and the application has to cope with both. When Claude answers the arithmetic question directly, there are no tool results, so the unconditional append produces an empty message.

**Diagnosis.** Look at the stop reason, the field on every response that explains why Claude stopped generating:

```python
print(response["stopReason"])
```

The value `"tool_use"` signals that the model wants a tool called. If the empty messages follow responses that have some other value, the code is handling tools on turns where none were requested.

**Fix.** Restructure the conversation as a loop that branches on the stop reason. On each pass:

1. Send the current messages to Claude.
2. Add Claude's response to the message history.
3. Check whether the stop reason is `"tool_use"`.
4. If it is, run the tools, add their results to the conversation and start the next pass.
5. For any other stop reason, leave the loop.

After this change, tool results enter the history only on turns where Claude asked for a tool, and a direct answer ends the exchange with nothing further appended.